Threads in a Claude Managed Agents (beta) dynamic workflow run each have their own conversation history, but all of them use the session's one container and its files. A file that one thread writes is therefore within reach of the rest. For agents that are meant to judge independently, the separation has to come from the prompts that the workflow writes for them. When reading a workflow, check that those prompts keep each judge away from the files of the others.